**Q: Where do I list the supported delivery modes for each event type? I assumed I'd hand-write the `delivery` array.**

By default you don't declare them. In the non-normative SDK guidance of SEP-3415, the MCP Events Extension (created 2026-10-05), the server SDK infers the modes from configuration and transport, then computes the `delivery` array in `events/list` responses:

- **Poll** SHOULD be enabled by default, so it is available unless you opt out. It is backed by your check function (which finds changes since a cursor) when you provide one, and otherwise by the SDK's ring buffer of emitted events.
- **Push** is available when the transport supports streaming, meaning Streamable HTTP or stdio.
- **Webhook** is available when the server has `webhook_ttl` configured.

Any mode that you explicitly disable is removed from the array.